# Questions and Answers: Finding the SDK Class for a Claude API Error Code

**Where are all the error codes listed?**
The Claude API reference gives the full list under `ErrorDetails`. An error code identifies one specific error, and it appears in a response as `error.details.error_code`.

**How do I know which codes a particular method can return?**
Read that method's doc comment in the SDK. It names the class or constant for every code the method can return.

**What do the names look like?**
They are derived from the code. In the latest SDK versions, `enforced_spend_limit_reached` appears as:

| Language | Name |
|---|---|
| Rust | `ErrorCode::EnforcedSpendLimitReached` |
| Go | `anthropic.ErrorCodeEnforcedSpendLimitReached` |
| C# | `Anthropic.Models.AnthropicEnforcedSpendLimitReachedException` |
| PHP | `Anthropic\EnforcedSpendLimitReachedException` |
| Java | `com.anthropic.models.EnforcedSpendLimitReachedException` |
| Ruby | `Anthropic::EnforcedSpendLimitReachedError` |
| TypeScript | `Anthropic.EnforcedSpendLimitReachedError` |
| Python | `anthropic.EnforcedSpendLimitReachedError` |

**Can I reuse that namespace for a different code?**
Not safely. Classes for other codes might live in other namespaces. Search the SDK's own code for the class name to see where it is defined.

**Once I have the class, where does its branch go?**
Ahead of any broader branch. The spend cap shows why: the Messages API sends `enforced_spend_limit_reached`, which signals that the monthly spend cap is reached, with HTTP 429. A general 429 branch placed first, such as `anthropic.RateLimitError` in Python, would catch the error before the code's own branch ran.